`client.messages.batches.results(id)` is used in two steps in Anthropic's TypeScript SDK. The call is awaited first, and the value it yields is an async iterable, an object that `for await` walks through item by item. Each item is the result of one request from Claude's Message Batches API. The `id` argument comes from the batch object that `client.messages.batches.create()` returned, named `messageBatch` below.

```typescript
for await (const result of await client.messages.batches.results(
  messageBatch.id,
)) {
  console.log(`[${result.custom_id}] ${result.result.type}`);
}
```